Turning off the Artifact tool in Claude Code takes a `false` value for `enableArtifact` in a settings file such as `~/.claude/settings.json`:

```json
{
  "enableArtifact": false
}
```

Once any user, project, local or managed file sets that value, no other file can switch the tool on again. The similarly named `disableArtifact` key may look like the natural choice, but it is deprecated in favor of `enableArtifact`.